**I assumed you'd need Cyber Verification Program access to use Claude Security, since it involves Claude Mythos. Is that right?**

No, that assumption is mistaken. Anthropic's October 21, 2026 announcement says that Claude Security, its product for finding vulnerabilities in code repositories, is powered by Anthropic's full family of models, including Claude Mythos, "with no Cyber Verification Program access required." You are correct that Claude Mythos is among the models behind the product, but an organization does not have to hold access to that program in order to use Claude Security. As of that date, the latest version was in public beta for Claude Enterprise customers.